`org_api_key_limit_exceeded` and `workspace_api_key_limit_exceeded` are error codes of the Enable API Key endpoint, `POST /v1/organizations/api_keys/{api_key_id}/enable`, which belongs to the Claude API's beta organization API and turns a disabled key back on. Both codes come with HTTP status 400. Whichever one applies appears as the value of `error.details.error_code` in the response body.